# Worked example: tracing addresses through a browser toolset URL policy

In the Anthropic Python SDK's browser toolset (`browser_toolset_20260801`, used through `client.beta.messages`), a `url_policy` approves a `navigate` address by returning `None` and blocks it by raising `ToolError`. The factory below is Anthropic's example, which is not meant for production. It returns a `BetaURLPolicy`.

```py
import re
from urllib.parse import urlsplit
from anthropic.tools import ToolError
from anthropic.tools.browser import BetaURLContext, BetaURLPolicy

def example_policy(allowed_hosts: list[str]) -> BetaURLPolicy:
    hosts = [host for host in (entry.strip().lower().rstrip(".") for entry in allowed_hosts) if host]

    def policy(_context: BetaURLContext, url: str) -> None:
        if re.search(r"[\s\x00-\x1f\x7f]", url):
            raise ToolError("blocked: the address contains whitespace or a control character")
        with_scheme = url if re.match(r"[a-z][a-z0-9+.-]*:", url, re.I) else f"https://{url}"
        parts = urlsplit(with_scheme.replace("\\", "/"))
        host = (parts.hostname or "").lower()
        if parts.scheme not in ("http", "https") or not any(host == h or host.endswith("." + h) for h in hosts):
            raise ToolError(f"blocked: {url} is not on an allowed host")

    return policy
```

Take `example_policy(["example.com", "iana.org"])` and these inputs:

| address | outcome | reason |
|---|---|---|
| `example.com/page` | allowed | With no scheme, it is judged as `https://`. |
| `https://WWW.IANA.ORG` | allowed | The lowercased host ends with `.iana.org`. |
| `https://notexample.com` | refused | The host neither equals an entry nor ends with `.example.com`. |
| `ftp://example.com` | refused | The scheme is not `http` or `https`. |
| `https://other.test\@example.com` | refused | The backslash becomes a slash, so the host is `other.test`. |
| `" file:"`, with a leading space | refused | The first check catches the whitespace. |
| `https://[bad` | refused | `urlsplit` raises a parse error, which also refuses. |

The whitespace check comes first because a browser, or a `strip()` in the driver, removes such characters before reading the scheme. Without it, the policy and the browser could disagree about which scheme `" file:"` has. Calls to `back`, `forward` and `reload` are absent from the table because the policy is never asked about them.